**Only 20 tunnels come back from the Admin API tunnel list. How do I get more per request?**

Twenty is the default page size. On the Anthropic Admin API endpoint `GET /v1/organizations/tunnels`, which lists an organization's MCP tunnels, the optional `limit` query parameter sets the maximum number of tunnels returned in a single page. Its default is 20, its minimum is 1 and its maximum is 1000. A request to `/v1/organizations/tunnels?limit=1000` asks for the largest allowed page. If tunnels remain beyond that page, the response's `next_page` field holds a cursor to pass as `page` in the next request. The endpoint is deprecated, superseded by `/v1/tunnels` on the Claude API, and will be removed after a migration window.